**Q: Planning an internal dashboard in Java that touches Messages, Managed Agents, and admin operations. Will one SDK handle all three?**

Mostly, with one gap to plan for. Anthropic's client SDKs, the Java SDK included, are Messages API clients that also cover Claude Managed Agents, the service that runs agents in Anthropic's managed infrastructure. For the Admin API, they cover most of it but not all. Messages and Claude Managed Agents are within the Java SDK's scope, while the admin side needs a check: list the Admin API operations your dashboard depends on and confirm that each is available in the SDK before committing to the design. The partial Admin API coverage describes the client SDKs as a group, and is not specific to Java.